An estimator at a machine shop receives a phone photo of a bracket print. The picture holds no dimensions as text, and she wonders whether Claude can guess how tight the bore must be.

The `customer-inquiry-intake` skill in the Claude for Manufacturing plugin, which turns a customer's request for quote (RFQ) into an intake form, rules guessing out. For a drawing that is an image with no dimensions in text, it tells Claude to extract what is visible, mark the line for human review, and never infer a tolerance from a drawing.

A second print in her package has a slot with no callout and a general tolerance note. That case is handled differently. Claude applies the note to the slot, cites the note, and records:

```
reading_basis: general_note
```

The skill counts this as reading, because the tolerance comes from a note the customer wrote.